**Q: Do I have to check everything Claude Code does with the same level of care? A full review after every little task feels like overkill.**

No. Scale the check to how little of the run you watched. For a short Claude Code session where you sat there and saw the messages scroll by, a quick glance is enough.

An unattended run is different, and so is a job that fired in continuous integration with nobody in the loop. Those need a real check before you ship the work. No one saw what happened during the run, so you have to reconstruct it after the fact. In practice that means reading the diff yourself, confirming that the tests were actually run and passed, and getting a second review on anything that matters.